`claude-code-plugins` is a Claude Code plugin marketplace in the `anthropics/claude-code` repository, and it is deprecated. New plugins should come from the official marketplace instead, installed from the shell:

```bash
claude plugin install <plugin>@claude-plugins-official
```

If a tutorial includes a step that runs `/plugin marketplace add anthropics/claude-code`, skip that step.